Nightly smoke tests for a tenant-notice drafting service bill their Claude requests through a connection to the company's own account, since that was the quickest way to exercise the customer-pays flow. The engineer wonders whether those tests will keep passing after launch.

The flow is Linked billing (beta on the Claude API), in which a customer links an organization to an app and pays for requests billed to it. Until the app is live, a test user may link the organization that owns the app. One condition matters here: if Anthropic has limited that organization to billing customers, the self-link works only while the app's status is **Testing**. Once the app is published, requests billed through that link get `linked_billing_required`. The engineer should find out whether the limit applies and, if so, stop depending on the self-link before publishing.